Reading back the settings she had just saved for a knitting-pattern checker, a hobbyist developer sees a field she never sent and wonders whether her request was incomplete. Her per-tool entry was:

```json
{ "name": "web_fetch", "enabled": false }
```

The request was fine. In the `configs` array of the Claude Managed Agents toolset `agent_toolset_20260401`, `name` identifies the built-in tool. An entry's `type` has the same value as `name`, and requests may omit it because the server infers it. Responses always include it, so the entry above comes back with `"type": "web_fetch"`. Her code can keep sending the short form and rely on `type` when parsing what is returned.

Besides `enabled` and `permission_policy`, entries for `web_search` and `web_fetch` accept web settings. If the checker later needs to read pattern sites, `allowed_domains` or `blocked_domains` can restrict those two tools.